**Fetching a shared Datadog dashboard or the dashboard lists**

When a Datadog dashboard has been shared publicly, its token is what identifies it in the API request for that shared copy. When the goal is instead to see dashboard lists, a separate path under `lists` applies. The datadog-api skill in Anthropic's claude-tag-plugins repository records the two calls as follows, shared dashboard first and lists second:

```
GET /api/v1/dashboard/public/{token}
GET /api/v1/dashboard/lists/manual
```